**Cleaning up a departed member's plugin or a Git-synced plugin**

An administrator tidying a Claude Enterprise inventory should look at each plugin's marketplace first. If the marketplace is `manual`, the plugin can be deleted by API, and a former member's plugin qualifies just as an organization-owned one does. If the marketplace is synchronized from Git, a delete attempt fails with `400`, and the options are editing the repository to drop the plugin or removing the marketplace in claude.ai. The marketplace type therefore decides whether the Plugins API call `DELETE /v1/organizations/plugins/{plugin_id}` can be used.